**I'm cleaning up cloud permissions and want to pull Anthropic's access to our EFS bucket. That only stops storage writes, right? API traffic carries on?**

Don't count on that. You can remove Anthropic's access to a customer-owned storage bucket in Enterprise Frontier Safeguards (EFS, in beta), but the effect can reach your traffic. EFS requires the bucket for Sealed Safety Data (prompts, responses, and model reasoning encrypted in Anthropic's format), so requests in the affected workspace may be refused until access is restored.

Treat the removal as a procedure and not as routine permission cleanup. Follow the documented "Stop using your bucket" steps, and follow them in order. That holds whether the bucket is on Amazon S3 or on Google Cloud Storage.